Parents open a bedtime-story app and wait while Claude writes a full tale. The developer has already removed preambles and set an output shape, and the remaining length is the story itself.

Once output has been shortened, the next Claude API lever for long visible output is generating it faster. There are two routes. Fast mode produces faster output and costs more, so it goes on the list of options marked as a paid lever. The other route is a different model.

Switching models needs more care than it first appears. A faster model isn't automatically a faster task, and moving to one is a migration. If the current model is larger than storytelling needs, the developer sweeps model and effort together on the eval, comparing combinations of the two with the current setup in the same run.